"Rivet Event-Driven API Orchestrator" is a use-case guide in the Zoom plugin, a partner-built Claude plugin for planning, building and debugging Zoom integrations that lives in the anthropics/knowledge-work-plugins GitHub repository. The guide describes using Rivet to build a Node.js backend that does two jobs: it handles webhook events from Zoom, and it performs Zoom REST API actions. Both jobs are carried out with Rivet's typed module clients. The file sits at `partner-built/zoom-plugin/skills/general/use-cases/rivet-event-driven-api-orchestrator.md`.